**My agent sends several related requests that use programmatic tool calling on the Claude API. Any easy performance wins?**

There are two. Programmatic tool calling lets Claude write code that invokes your tools inside a code execution container, and it requires the code execution tool at version `code_execution_20260120` or later. First, reuse the same container across related requests so that state is maintained from one request to the next. Second, batch similar operations into a single code execution when possible. Twenty lookups of the same kind belong in one script run, because grouping calls in one execution reduces overhead compared with separate model turns. Watching the container IDs across your requests tells you whether reuse is really happening.